A document-tagging service gives users no free-form prompt box, and it covers its whole Claude application with one user profile, the API record that identifies an application's or customer's requests. A large manufacturer now wants safety data in its own bucket under its own key. The developer assumes that no vetting is needed, as before.

Enterprise Frontier Safeguards (EFS), in beta for customer traffic on Claude Platform, treats this case differently. A customer who holds the key and bucket must be eligible, whether or not the offering is promptable, meaning that end users send open-ended prompts and get open-ended output.

Order matters. The developer first onboards the manufacturer as far as Anthropic's approval of its user profile, and then sets up the manufacturer's bucket and key.